**Decision guide: retrieval design and tooling for summarization with Claude**

The recommendations below come from the Claude Cookbook guide "Summarization with Claude" (published August 7, 2024).

**Are the documents large, or is precise retrieval crucial?** Those are the two scenarios in which Summary Indexed Documents excels. It is a Retrieval-Augmented Generation (RAG) approach that summarizes each document, scores the summaries for relevance to a query, optionally reranks the top results, and then presents the relevant material to the language model.

**Which adjustment fits the problem at hand?**

| Situation | Practice |
|---|---|
| Summaries seem too thin or too long | Experiment with different lengths to balance conciseness and informativeness |
| Results need more precision, especially with a larger document set | Consider multiple rounds of reranking |
| The same queries arrive repeatedly | Cache summaries and initial rankings to improve performance |

**Is there one correct summary to test against?** Often there is not. A document can be summarized in many ways, and different summaries may be equally valid. Which aspects matter more or less depends on the use case, so a team indexing subleases should decide what its readers need from a summary before judging quality. The guide calls this evaluation hard work.

**Notebook or dedicated tooling?** A Jupyter Notebook is a good place to begin prompt engineering. Once datasets grow larger and prompts become more numerous, tooling that scales becomes important. For that stage the guide evaluates summaries with Promptfoo, an open source LLM evaluation toolkit.